The team behind a warehouse inventory chatbot has made a key in AWS KMS and copied its ARN, the identifier AWS gives the key. They want Claude Platform to know about this key so that it can later protect the chatbot's workspace.

The Admin API registers it as an external key, the first step in setting up a customer-managed encryption key (CMEK). For AWS KMS, `provider_config` has the type `"aws"` and carries the ARN in `kms_arn`. With an `org:admin` access token in `ANTHROPIC_AUTH_TOKEN` and `ANTHROPIC_API_KEY` unset, the Python SDK call is:

```python
client = anthropic.Anthropic()

external_key = client.organization.external_keys.create(
    display_name="<friendly-name>",
    geo="us",
    provider_config={"type": "aws", "kms_arn": "<key-arn>"},
)
```

They keep `external_key.id` for validating and attaching the key. An organization on Claude Platform on AWS follows that offering's own CMEK steps instead.